Choosing the right at issue comes early in an infringement triage. A question of secrecy, reasonable measures and misappropriation points to trade secret. A claim-chart first pass, read literally and under the doctrine of equivalents, belongs to patent. Substantial similarity, fair use and the DMCA safe harbor fall under copyright, and confusion, dilution or false advertising under trademark. Users who cannot tell may pick mixed / not sure. Claude offers this five-option menu at the top under `infringement-triage`, a skill in Anthropic's claude-for-legal ip-legal plugin.